**Saved-approval options in Claude Code VS Code permission prompts**

Some options in a Claude Code VS Code extension permission prompt save your approval. The option's label says where it is saved, such as "all projects" or "this session". You can change that location from the keyboard: focus the option and press the `Left` or `Right` arrow key. This keyboard control requires Claude Code v2.1.268 or later.